**`"idleCompaction": false` in Claude Code**

Setting `idleCompaction` to `false` turns off two Claude Code behaviors at once. One is idle compaction, which summarizes a long conversation you've stepped away from. The other is the automatic summary on resume, announced by the message `Resumed from a summary to save usage`, which means Claude Code compacted the session you resumed. The key needs Claude Code v2.1.290 or later.

```json
{
  "idleCompaction": false
}
```